Signing in to a Claude apps gateway can be done in the terminal when the Claude Code VS Code extension's sign-in screen sends you there. Install the Claude Code CLI, click **Run `claude` in terminal**, then run `/login` in that terminal. Take this route if you prefer not to update the extension, or if updating it, which is the first thing to try, didn't clear the notice. The notice in question is a sign-in screen message whose ending reads `managed by your organization and must be completed in the terminal.`